`%APPDATA%\Zoom\logs\` is the folder where a developer should look for SDK logs when a problem with the Zoom Windows Meeting SDK persists. The path is given by the "Common Issues & Troubleshooting Checklist" in the partner-built Zoom plugin, found in the GitHub repository anthropics/knowledge-work-plugins. Checking these logs is the first of five steps that the checklist lists under the heading "Still Having Issues?", ahead of enabling debug output and verifying the SDK version.